**How to Start Auditing an Eval Someone Else Wrote**

Suppose a colleague hands you an eval for a Claude API application, meaning a case set with a runner and a grader, and asks you to build on it. An eval health checklist serves here as a verification pass that comes before any further work. Proceed in this order.

1. **Confirm that it runs.** Execute the eval end-to-end on a handful of cases. If you cannot, locate a recent results file. A surprising number of debates about eval quality turn out to concern code that does not currently execute, so this step comes ahead of deeper auditing.

2. **Open the real artifacts.** Each check is made against the eval's code, its config and its data. The README is not the thing being audited.

3. **Work through the five groups of checks.** Task design asks whether the cases are right. Harness design asks whether the scaffolding is right. Metrics hygiene asks whether cost and latency are measured correctly. Grader design asks whether the scoring is right. The last group asks whether the eval can detect the change you are after, that is, whether there is enough signal for the decision.

4. **Report with observations and suggestions.** The checks themselves are phrased as firm instructions, but your write-up to the author should not hand down verdicts. The person who built the eval almost always knows something that justifies a choice an outsider would flag.